Beta is the status of Claude Managed Agents on all four of its supported platforms:

- Claude API: beta
- Amazon Bedrock: beta
- Claude Platform on AWS: beta
- Claude Models on Google Cloud (Anthropic managed): beta

The product substitutes managed infrastructure for a hand-written agent loop. On Amazon Bedrock, parts of the general migration guidance do not apply as written.